**Workshop exercise: match the request to the Claude monitoring partner**

Seven platforms offer ready-to-use integrations for monitoring Claude API usage and cost: CloudZero, Datadog, Grafana Cloud, Harness, Honeycomb, Tempo and Vantage. They supply dashboards, alerting and analytics, so a team can watch its usage without writing custom code. Pair each request below with the platform whose description fits it most closely.

1. "Show me which Jira work items our Claude spend belongs to."
2. "We want LLM observability without installing an agent, with dashboards and alerts already built."
3. "Our data flows through OpenTelemetry, and we want to query and visualize it in depth."
4. "Give us LLM Observability where tracing and monitoring are automatic."
5. "I need to track costs and also forecast them."
6. "One FinOps tool should manage both cloud cost and AI cost."
7. "We want a FinOps view centered on LLM cost and usage."

**Answers**

1. Tempo, which attributes usage and cost to Jira work items.
2. Grafana Cloud, an agentless integration with out-of-the-box dashboards and alerts.
3. Honeycomb, which offers advanced querying and visualization through OpenTelemetry.
4. Datadog, whose LLM Observability includes automatic tracing and monitoring.
5. CloudZero, a cloud intelligence platform for tracking and forecasting costs.
6. Harness, a FinOps platform for cloud and AI cost management.
7. Vantage, a FinOps platform for LLM cost and usage observability.

Requests 6 and 7 are the easiest to swap, because Harness and Vantage are the two FinOps platforms in the group. The wording that separates them is "cloud and AI cost management" for Harness and "LLM cost and usage observability" for Vantage.